**Q: Our product is standardized on an older Opus release. Does the Swift package for Apple's framework cover 4.x models, or just the 5 series?**

Several 4.x models are covered. Claude for Foundation Models (beta on the Claude API) supports these IDs in the Opus, Sonnet and Haiku families:

- **Opus:** `claude-opus-5-6`, `claude-opus-5-5`, `claude-opus-5`, `claude-opus-4-8`, `claude-opus-4-7`, `claude-opus-4-6`, `claude-opus-4-5-20251101`
- **Sonnet:** `claude-sonnet-5-6`, `claude-sonnet-5-5`, `claude-sonnet-5`, `claude-sonnet-4-6`
- **Haiku:** `claude-haiku-5-5`, `claude-haiku-4-5-20251001`

Fable and Mythos models are supported as well. In Swift you name a model with a `ClaudeModel` value, so check that type in Xcode to see which constants your package version includes. An ID with no constant can still be used by constructing a `ClaudeModel` with explicit capabilities.